**Q: If a refusal lands mid-stream, must I open a second stream for the fallback model myself?**

You don't. Client-side fallback, the beta Claude SDK middleware that retries refusals on models you list, adds the fallback model's events to the stream that's already open. In Python, your loop stays the same, and the final message names the serving model:

```python
from anthropic import Anthropic, BetaFallbackState, BetaRefusalFallbackMiddleware

client = Anthropic(
    middleware=[BetaRefusalFallbackMiddleware([{"model": "claude-opus-4-8"}])],
)
state = BetaFallbackState()

with (
    state,
    client.beta.messages.stream(
        model="claude-opus-5-5",
        max_tokens=1024,
        messages=[{"role": "user", "content": "How do I prevent buffer overflows in C?"}],
    ) as stream,
):
    for text in stream.text_stream:
        print(text, end="", flush=True)
    response = stream.get_final_message()
print("\nServed by", response.model)
```

The `state` object records the model that took over for this conversation. One warning applies: certain refusals aren't retried in a stream, so you must still check the stop reason.